To change where requests go, an engineer on a concert-ticket support bot adds `--base-url` to her commands, as she always has. Since the team began using Claude through Amazon's cloud, the flag changes nothing.

With Claude Platform on AWS, the `ant` CLI (1.42.0 or later) sends commands to the AWS gateway and uses neither `--base-url` nor `ANTHROPIC_BASE_URL`. The gateway URL has its own override: the `--aws-base-url` flag or the `ANTHROPIC_AWS_BASE_URL` variable.

```sh
export ANTHROPIC_AWS_BASE_URL="your-gateway-url"
ant models list
```

This sits alongside the usual AWS setup of `AWS_REGION` and `ANTHROPIC_AWS_WORKSPACE_ID`. One subcommand is outside all of it: `ant beta:worker` doesn't read the AWS settings, so she should not expect the region, workspace ID or gateway override to affect it.